**Questions and answers: does the Anthropic Terraform provider undo other people's edits?**

The answer depends on the resource and on the direction of the change.

*A teammate published a new version of a skill that I manage with `anthropic_skill`. Which files win?*
Yours become the newest version. The next plan prints a "Skill changed outside Terraform" warning, without any view of what differs in the files, and the apply that follows publishes your declared files as a new version.

*An agent updated a memory document during a Claude Managed Agents session. Is the edit safe?*
It can be overwritten if your configuration also manages that document's content. For documents that agents own, tell Terraform to ignore the content:

```hcl
resource "anthropic_beta_memory" "notes" {
  # other arguments omitted
  lifecycle { ignore_changes = [content] }
}
```

*Someone disabled a federation rule in a workspace where I enabled it through `anthropic_federation_rule_workspace`. Will it come back?*
Yes. That resource enables a rule in one extra workspace. You'll see the difference in the next `terraform plan`, and the next `terraform apply` re-enables the rule there.

*Someone enabled the rule in a different workspace. Will Terraform remove it?*
No, it stays enabled, and a plain plan shows nothing. Run `terraform plan -refresh-only` before your next apply to see the workspace in the rule's `workspace_ids`, because that apply stores the new list in state and later plans stay silent. If the rule has `applies_to_all_workspaces` set to `true`, both of these changes edit only the list.

*Can I learn who changed the rule's workspaces?*
The Compliance API records these changes and the person who made each.